**A scheduled task with an Unlink button**

An **Unlink** button on a scheduled task's page, in the Claude tab of Claude Desktop on third-party (3P), appears when the task's project was deleted by removing the automatic copy of earlier third-party sessions. The task still runs, but it no longer has the description or memory of that project. Copied scheduled tasks outlast the removal, as do copied live artifacts, designs, and slide decks.